# Two places where packages get installed: a comparison for Claude Managed Agents

"Installing packages" can mean two separate things in a Claude Managed Agents (beta) project.

## In your application

Your own code needs the Anthropic SDK to create agents, environments and sessions. A Python project runs `pip install anthropic`, and a TypeScript project runs `npm install @anthropic-ai/sdk`. Ruby uses `bundle add anthropic`, C# uses `dotnet add package Anthropic`, and Go uses `go get github.com/anthropics/anthropic-sdk-go/v2`.

PHP and Rust each bring a companion package. PHP installs Guzzle alongside the SDK with `composer require "anthropic-ai/sdk" "guzzlehttp/guzzle:^7"`. Rust runs `cargo add anthropic` and also `cargo add tokio --features macros,rt-multi-thread`.

## In the agent's sandbox

Code that the agent runs lives in a sandbox, and an *environment* is the object that defines that sandbox. What the code can reach from there follows from the environment's networking setting. This Python call creates a cloud environment:

```python
from anthropic import Anthropic

client = Anthropic()

environment = client.beta.environments.create(
    name="quickstart-env",
    config={
        "type": "cloud",
        "networking": {"type": "limited", "allow_package_managers": True},
    },
)

print(f"Environment ID: {environment.id}")
```

The networking type is `limited`, and `allow_package_managers` is true. With that combination, code executing in the sandbox can reach public package registries and code hosts. The returned `environment.id` is what a session later uses to refer to this environment.

A cloud environment is one of two options. A team that wants tools to run on its own infrastructure uses a self-hosted sandbox in its place.